**`/regulatory-legal:policy-diff`**

`/regulatory-legal:policy-diff` belongs to the regulatory-legal plugin in Anthropic's claude-for-legal repository. It diffs a regulatory change against the user's policy library, the folder of internal policies that the plugin indexes. The plugin's setup skill describes the result this way: "See exactly which internal policies a new rule impacts and what needs updating." As with every output of the plugin, the result is a draft for attorney review.